**Q: I'm inventorying Cowork data, and one user has no `~/Claude` folder. Isn't that where the Cowork files always are?**

It's the default, not a fixed path. Members can change the Cowork files folder, and some computers use `~/Documents/Claude`. To find the real location, open Claude Desktop on that computer, go to **Settings > Cowork**, and read the path under **Cowork files**. On Windows, `~` means `%USERPROFILE%`.

This folder holds artifacts, scheduled tasks, and project files for Cowork (local mode), and it is separate from the task folders in the Claude Desktop data folder. Claude Desktop doesn't delete it automatically, even with the HIPAA configuration applied, so check the path on each member's computer when you inventory or remove data.